The diagnostic report in Claude Desktop on 3P, from version 18.19841.0, helps administrators check a managed MCP server's `toolPolicy`, the setting that assigns permissions to tools by name. While the server is connected, the report lists every name in the `toolPolicy` that matches none of the tools the server offers. An entry whose `transport` is `policy-only` is left out of this check.